**Detecting `max_workflow_runs_error` in the event stream**

`max_workflow_runs_error` signals that a Claude Managed Agents session (beta) already has as many workflow runs open as allowed: 10 by default, idle runs included. A workflow run is one execution of a program the agent wrote. The server refuses the new run, the agent's tool call gets an error, and the client receives a `workflow_run.error`. The total number of runs over a session's life is unlimited. For a parsed `workflow_run.error` event in Python:

```python
if event["error"]["type"] == "max_workflow_runs_error":
    print("too many runs open")
```